A marketing team lead noticed that one of her writers had barely touched the free usage he received after trying Claude Cowork, while a heavier user on the team was working through hers quickly. Could the spare amount cover the busier colleague?

It could not. The $1,000 Claude Enterprise per-seat activation credits, announced in Anthropic's Claude changelog on June 2, 2026 for eligible new users on usage-based Claude Enterprise plans, paid only for the receiving user's own usage. They were also limited to two products, Claude Code and Claude Cowork. The writer's credits therefore covered his activity in those tools and nobody else's.

The order of spending was fixed as well: the credits were used before metered billing. A user's Claude Code and Cowork usage drew on the $1,000 first, ahead of the usage-based charges on the plan.